Listing the available AI Companion features in a Windows app that embeds Zoom meetings means walking an `IList<AICompanionFeature>*` with `GetCount()` and `GetItem(i)`. That list comes from `GetAvailableFeatures()`, and a companion method, `IsAICompanionEnabled()`, checks status. As the partner-built Zoom plugin for Claude shows in C++, both belong to the Zoom Meeting SDK's `IMeetingAICompanionController*`, returned by `GetMeetingAICompanionController()` on the `IMeetingService*` from `SDKInterfaceWrap::GetInst().GetMeetingService()`.

```cpp
#include "zoom_sdk.h"

// Get AI Companion controller
IMeetingService* meetingService = SDKInterfaceWrap::GetInst().GetMeetingService();
IMeetingAICompanionController* aiController = meetingService->GetMeetingAICompanionController();

// Check status
bool isEnabled = aiController->IsAICompanionEnabled();

// Get features
IList<AICompanionFeature>* features = aiController->GetAvailableFeatures();
for (int i = 0; i < features->GetCount(); i++) {
    AICompanionFeature feature = features->GetItem(i);
}
```